**Reusing one migration plan for two 4.5 models headed to Claude Sonnet 5.6**

A team that has already planned a move from Claude Sonnet 4.5 to Claude Sonnet 5.6 can carry that plan over to its other 4.5 workload almost unchanged. Assistant prefills still need replacing, so does `output_format`, and there is still no 128,000-output-token batch step to add. The single addition concerns advisors: swap out any that Claude Sonnet 5.6 rejects, and be ready for encrypted advice. With that line added, the plan is the Claude Haiku 4.5 checklist.